**A teammate deleted a session that one of our Claude Managed Agents dreams was still using as input, and the API simply let him. Is that a bug?**

No, that is how it works. A dream (research preview) is an asynchronous job that rebuilds a memory store from an input store plus past sessions. While it is `pending` or `running`, the 400 guard covers a single action: archiving the dream itself. The inputs get no such protection.

The delete succeeds, and the dream pays for it. Removing an input session after the dream was created makes the dream fail with `input_session_unavailable`. Archiving or deleting the input memory store in that window makes it fail with `input_memory_store_unavailable`. Leave both kinds of input in place until the dream has finished.